**Test plan for a Claude Managed Agents stream consumer (TypeScript)**

These cases exercise a client that opens `client.beta.sessions.events.stream(session.id)`, reads history from `client.beta.sessions.events.list(session.id)`, and then tails the stream while deduplicating on event ID. Feed the consumer scripted event sequences. `handle()` is the application's event handler.

**Case 1: termination.** Emit `session.status_terminated`. The loop must break.

**Case 2: finished turn.** Emit `session.status_idle` with a `stop_reason.type` other than `requires_action`. The loop must break.

**Case 3: idle that needs the client.** Emit `session.status_idle` with `stop_reason.type` equal to `requires_action`. The loop must keep reading. Cases 1 and 2 are the only exits:

```ts
if (event.type === 'session.status_terminated') break
if (event.type === 'session.status_idle' && event.stop_reason.type !== 'requires_action') break
```

**Case 4: terminal event seen twice.** Place one terminal event in both the history and the stream. Expect a single `handle()` call and a loop that exits. An implementation that uses `continue` for known IDs hangs here, since it never reaches the two tests above. Deduplication may guard `handle()` only.

**Case 5: live preview.** Emit an event that has no `id`, as live previews do. It must be skipped ahead of the seen-ID lookup:

```ts
if (!('id' in event)) continue
```

**Case 6: stream throws.** Raise an error mid-stream. Expect the full reconnect procedure to run again.

**Case 7: stream closes cleanly.** End the stream with no error and no terminal event, which the server can do when a stream is quiet. The expected result matches Case 6. A client that treats the end of iteration as completion fails this case.